**Seeing which member a project activity row belongs to**

Breaking a project's activity out per member is done by adding `group_by[]=user_id` to a Get Project Usage request (`GET /v1/organizations/analytics/projects`). This beta Claude API endpoint is open to organizations on a Claude Enterprise plan whose API key has the `read:analytics` scope. Each grouped row identifies its member with a tagged value like `user_...`, placed in the row's top-level `user_id` field. Without that grouping the field is absent, although a nested `user_id` for the project's creator can still appear inside `created_by`.